Having already run the baseline self-hosted sandbox example, a developer building a recipe assistant asks what she would actually have to change to give her agent a lasting memory. Anthropic's claude-quickstarts repository answers with the docker-memory demo, which is the `docker/` demo plus exactly two things.

First, the container runs the Python SDK's `EnvironmentWorker`, the component that downloads the session's memory store and syncs edits back. In `docker/`, each container runs `ant beta:worker run` instead. Second, the environment key, the credential the host uses to claim work from the self-hosted environment, never enters a container. In `docker/`, that key is used everywhere, including inside the containers. The host side stays familiar to her: it is the same `ant` CLI poller in both demos.